**I'm getting 403 on one Claude API endpoint with a federated token. Should I go back and debug my JWT claims?**

Look at the scope instead. If the Workload Identity Federation exchange succeeded, Anthropic already accepted your identity provider's JWT and minted a token. A 403 on a later Claude API request means the minted token's scope does not grant access to that endpoint.

The scope comes from the federation rule that matched, so check the rule's `oauth_scope` against what the endpoint needs. The response from `POST /v1/oauth/token` also includes a `scope` field showing the OAuth scope the rule granted. Problems with JWT claims show up earlier, as `401 authentication_error` from the exchange itself.